**Could someone show a complete working Python call that attributes a Claude Opus 5.5 request on Amazon Bedrock to one end customer?**

Use the latest SDK client for Claude in Amazon Bedrock (`bedrock-mantle`), which is `AnthropicBedrockMantle` in Python, and pass the customer's user profile ID as `user_profile_id`:

```python
from anthropic import AnthropicBedrockMantle

client = AnthropicBedrockMantle(aws_region="us-east-1")

message = client.messages.create(
    model="anthropic.claude-opus-5-5",
    max_tokens=1024,
    messages=[{"role": "user", "content": "Hello, Claude"}],
    user_profile_id="uprof_011CZkZCu8hGbp5mYRQgUmz9",
)

print(message)
```

That one argument is all the call needs. The client places the value in a top-level `user_profile_id` field of the request body, which is where Amazon Bedrock looks, since it doesn't read the `anthropic-user-profile-id` header. Before sending IDs, link the AWS account to the organization that created the user profile.